**The advisor truncation marker**

`[Advisor output truncated at max_tokens=2048.]` is the marker that the Claude Messages API appends to advice text when the advisor model reaches its cap in the beta advisor tool (`advisor_20260301`). The number names your own cap. The executor model, which requested the advice, receives the notice in its own context. With a plaintext `advisor_result`, your client can see the marker as well. It appears only when `max_tokens` is set on the advisor tool definition.